**Token counting checks client-side estimates for Claude Opus 5.6**

Token counting is the reference to compare client-side token estimates against after a move from Claude Opus 4.6, 4.5 or 4.1 to Claude Opus 5.6. The comparison matters because the tokenizer changed, and the same text can take up to about 35 percent more tokens. Besides checking estimates, add headroom in three places:

* `max_tokens` (Java and PHP: `maxTokens`; C# and Go: `MaxTokens`)
* compaction triggers
* cost estimates